**Remote Control sessions and their folder in Claude Code**

Remote Control sessions were changed in Claude Code 2.1.321, released November 9, 2026, to keep the folder they were started in. Before that release, a client connected to a session could move it to another folder. From 2.1.321 on, a connected client can no longer do so, and the starting folder stays the session's folder.